Nobody in the newsroom's tools team can say who last changed the instructions of their headline-suggestion agent. The settings live inside TypeScript application code that several people edit, mixed in with the code that serves editors' requests.

For Claude Managed Agents, the recommended setup is to define agents and environments as version-controlled files and sync them with the `ant apply` CLI command. That splits the work in two. The CLI owns the control plane, meaning the creation and updating of agents and environments. The application owns the data plane, meaning sessions started through `client.beta.sessions.create` with the stored agent ID.

The team moves the agent and environment definitions into files in their repository, runs `ant apply` to sync them, and leaves only session code in the app. Calling `client.beta.agents.create` or `client.beta.environments.create` from code remains available for cases where they must provision programmatically, and even then it belongs in setup.